A Claude application that turns a feature on partway through a conversation may lose its cached system prompt and cached messages while its cached tool definitions stay usable. Three changes produce this pattern in prompt caching. Two of them modify the system prompt: toggling citations and toggling web search. The third is the speed setting, when a request moves from standard speed to `speed: "fast"` or back.